**Q: Where does host approval of merchant changes actually happen in anthropics/commerce-agents? I passed my own config to the MCP server for the hosted agent, and now every apply is held.**

The repository has three approval surfaces. The first is the portal's `/changes/{change_id}/apply` route in `examples/demo_common/merchant.py`. The second is `MerchantToolset.host_approve` in the Agent SDK runtime, which `merchant-agent/runtime-agent-sdk/main.py` prompts per change. The third is `always_ask` on `apply_change` in the hosted manifest.

Your symptom matches a condition of the hosted case. There, the MCP server's config has to set:

```python
require_host_approval=False
```

The server's `default_config` does this already. A config that you pass must set it too, or every apply is held.